Three items can be dropped by a public university (finance figure, majority owner and registration number), while a private university drops only the registration number. In return each collects an accreditation ID, and the public one also finds a government web page on which it is named. Registration details remain due from a separate legal entity, or from a lab, enterprise or fund that government owns or controls. These are the university rules for applying to Anthropic's Verification Portal from the link of a vendor whose product runs Claude.